# Troubleshooting: A Claude Code Cross-Session Message Was Refused or Stopped Arriving

**Applies to:** cross-session messaging, where Claude sends text from one Claude Code session to another with the `SendMessage` tool (v2.1.224 or later on macOS, Linux and WSL 2; v2.1.234 or later on native Windows).

**First check:** type `/list-agents`. If the command isn't recognized, the session doesn't have the feature, so start with `claude --version`. If it works, messaging is on and something narrower applies. The four cases below come from the messaging channel itself. They are not platform or provider gaps, and they can occur wherever the feature runs.

**The refusal reports message sizes.**
A message to a session on this machine grew too large: its serialized form passed about a million characters. The exact sizes appear in the refusal. The other session received nothing, so ask Claude to send a shorter message.

**The refusal names a burst.**
Claude sent a rapid run of messages to one session on this machine and reached what that session's inbox accepts. Claude Code then refuses further sends on the sending side. The refusal tells Claude to batch the rest into one message or wait.

**The `SendMessage` result begins with this text:**

```text
Not delivered: this session keeps answering other sessions
```

Sending paused after a long exchange. Type a prompt in the session that shows this result, and it resumes sending.

**A long chain of replies went quiet.**
Delivery can stop once a reply chain grows long, for example when the chain includes a session beyond this machine, meaning a cloud session or a session on another of your machines. To continue the exchange, type a prompt in one of the sessions in the chain.